More than 50,000 jobs of lag in the result-recording listener was the threshold for an alert on Anthropic's test selection service. At that point Claude would ping Sachin Malhotra and pick up their discussion of what to do next. By his account, Claude frequently made the case for overhauling the service, though another patch was the usual decision. The monitoring ran for months as one long-running session in an internal version of Claude Tag.